**Side by side: a quick eval script and a trustworthy one for a Claude app**

Any runner for an eval of a Claude-powered application does the same basic work. It loads inputs, runs the app on each, grades each output, saves per-case results and prints a summary. It may be a script, a test file or whatever suits the repository, such as a Click CLI in `scripts/` or a pytest test, and it should stay simple. Two runners can do all of this and still differ in how far their numbers can be trusted. In the table, `(case, rep)` is the key for one case and one repetition of it.

| Concern | Quick script | Trustworthy runner |
|---|---|---|
| Saving rows | One batch at the end | Each row as its case completes |
| Crash mid-run | Finished cases are lost | Finished cases are on disk |
| Restart | May write a duplicate-rep row | Idempotent on `(case, rep)`, skipping exactly what is written |
| Contents of a case | Score and transcript may come from different calls | Full transcript, `usage`, cost and grade from the same model call |
| Re-running a failed case | Unstated which attempt counts | Explicit rule for whose grade, transcript and usage are kept |
| Summary line | Headline score alone | Headline score plus a confidence interval |

The same-call requirement holds under any results layout, including one that the team already had.

The retry rule has a default, which is strict scoring per attempt. A case that passes only on retry is counted as a fail unless the eval's owner deliberately decides otherwise.

The confidence interval lets a reader judge whether a score reflects signal or noise.